**Marking "species unknown" in a sighting record**

A birdwatching app turns spoken field notes into sighting records. Because watchers can't always identify a bird, the developer marked the species field with `nullable` in the schema sent for structured outputs. After the upgrade from Claude Sonnet 5.5 to Claude Sonnet 5.6, requests return a 400 error.

The keyword `nullable` isn't part of JSON Schema. With structured outputs or strict tool use, Claude Sonnet 5.6 returns a 400 error for most keywords that JSON Schema doesn't define, and acceptance by Claude Sonnet 5.5 is no evidence that a keyword is safe.

The developer removes or replaces `nullable`, then checks the app's other schemas, including those on strict tools, for further nonstandard keywords. If the cleanup alters a tool definition, it should be applied in new conversations, since the API checks that tools before a returned thinking block haven't changed.